A teacher is generating a long study guide in Notion and wants chapter titles under which the detailed notes can be tucked away. She needs to know whether a title can hold other content beneath it.

In the Notion API, as described by the notion-api skill in Anthropic's claude-tag-plugins repository, titles inside a page are `heading_1`, `heading_2` and `heading_3` blocks. All three take the payload `{rich_text, color, is_toggleable}`, where `rich_text` is the array of text objects that makes up the title. Toggleable headings can have children, so setting `is_toggleable` to true is what lets the notes sit under the chapter title.

```json
{"type": "heading_2", "heading_2": {"rich_text": [{"text": {"content": "Chapter 3"}}], "is_toggleable": true}}
```

She can then add the notes with `PATCH /blocks/{id}/children`, using the heading's `id`.